**An async `PostToolUse` hook on `Write`**

This async `PostToolUse` hook for Claude Code runs a test script after every `Write` tool call. The `matcher` restricts it to `Write`, and `"async": true` sends the command to the background, so Claude continues working immediately while `run-tests.sh` executes.

```json
{
  "hooks": {
    "PostToolUse": [
      {
        "matcher": "Write",
        "hooks": [
          {
            "type": "command",
            "command": "/path/to/run-tests.sh",
            "async": true
          }
        ]
      }
    ]
  }
}
```